Mei is a freelance developer who has finished a small server that receives Zoom events for a client. The client asks where it could run, and Mei wants a short list to bring to their next call.

The webhook server example in the partner-built Zoom plugin names four deployment options for a Zoom webhook server:

- **Heroku**, deployed with `git push heroku main`
- **AWS Lambda**, using API Gateway plus a Lambda function
- **Vercel or Netlify**, as serverless functions
- **Self-hosted**, with Nginx, Node.js and Let's Encrypt

The example lists these without ranking them. Whichever one Mei picks, the endpoint still has to meet the example's deployment requirements: HTTPS, a public URL, TLS 1.2+ with a valid certificate from a Certificate Authority, a fully qualified domain name and a response within 3 seconds.